**Getting Claude Code to run a check before it commits**

To have Claude told to run a check immediately ahead of each commit, put that check in a project skill or user skill and name it `verify`. Claude Code added this to its commit guidance in version 2.1.286 (September 30, 2026), and the instruction depended on a skill with that name being present. Docs-only commits and tests-only commits fall outside it, so Claude is not told to run `verify` for those.